**Reference: the chartkit primitives**

chartkit is the Python kit behind the graphing skill of the claude-tag-data-viz plugin, published in Anthropic's anthropics/claude-tag-plugins repository. Its functions fall into four groups.

**Color.** `theme(bg, font)` sets matplotlib's rcParams and hands back resolved colors. The returned fields are `bg`, `dark`, `text`, `muted`, `grid`, `spine`, `accent`, `secondary`, `series` and `font_css`. Because foreground colors are derived from the luminance of the background, passing a dark `bg` yields a correct dark chart.

`palette(n, base)` returns n colors, and its behavior depends on `base`:

- Without a base, it cycles the default series.
- Given a hex color, it builds a ramp from that color.
- Given a list, it cycles through the list.

**Framing and static output.** `finish(ax, title, subtitle, source)` is the typographic frame, made of a left-aligned bold title, a muted subtitle and a small provenance caption. `save(fig, stem, formats, dpi)` writes `stem.png`, `stem.svg`, or both, then returns the paths.

**Interactive output.** `write_html(out, data, component_js, title, bg, font)` creates a self-contained page. React, ReactDOM, react-is and Recharts are inlined from `third_party/`, so the file opens offline. The JavaScript component passed as `component_js` reads `window.__CHART_DATA__` and renders into `#root`.

**Data helpers.** `zero_fill_days(pairs)` fills missing calendar days with zero, `rolling_mean(values, w)` computes a trailing average, and `log_floor(values)` gives a lower bound one decade down for log scales. The skill's instruction is to reach for these three small helpers only when they fit the data.